Adapting a Claude API Terraform configuration for agents hosted on Amazon Bedrock changes several things. The `organization_id` line is removed. An AWS region and an AWS account ID are supplied through `aws_region` and `aws_account_id`. Anything that isn't one of the provider's Amazon Bedrock types can't be used, and an agent's model becomes an inference profile ID such as `us.anthropic.claude-sonnet-5-5`. The argument that selects Claude Managed Agents on Amazon Bedrock in the beta Anthropic Terraform provider's `provider "anthropic"` block is this one:

```hcl
platform = "bedrock"
```